A ticketing company tried a new certificate authority (CA) on the Claude Enterprise MCP tunnel for its event tools, then returned to the old one. The team regards the new CA as abandoned, but nobody has confirmed that the second Docker Compose machine was rolled back.

Any proxy, including one on an added host, might still serve a certificate from the new CA. Revoking a CA makes requests fail immediately on installs that still use it, so the team has two options:

- Put the new CA's fingerprint on the list of CAs in use, so the Owner leaves it alone.
- Finish going back to the old CA on each host first, which removes the need to add it.

On research preview tunnels, these steps apply from release 3.0.0.